**I've used the Claude API for years. Can I charge a linked customer from whatever account my services already run as?**

Not under Linked billing, the beta Claude Platform OAuth feature for charging usage to a customer's Claude organization. Only one account can bill linked customers: your OAuth app's operator service account, a non-human account that lives in your Claude organization. Your back end sends each customer's Claude API requests as that account. There is one related credential. A customer's own OAuth access token is treated as the operator service account, but its reach is narrower: a request sent with Acme's token, for example, can bill Acme and no other customer.